The Brand Voice plugin's enforce-voice command, from Tribe AI, includes a path rule for its saved guidelines file, `.claude/brand-voice-guidelines.md`. It tells Claude: "Do NOT use a relative path from the agent's current working directory". The reason it gives is that in Cowork the agent runs from a plugin cache directory. Claude is directed to check for the file inside the user's working folder, the folder the user selected for the session.